**How Claude Code's `telemetry` mod reads the environment**

Claude Code's `telemetry` mod, the built-in plugin that records plugin analytics rows, limits what it takes from environment variables. When a variable's value is a secret, or names a person or a host, the mod reads only whether the variable is set and nothing more. The shell is recorded as its basename, drawn from a closed list.